Picture a company that sends some of its requests to Haiku and others to Opus, with one Skill serving both. Results from only one of them leave the other unverified, because how effective a Skill is varies by model. The enterprise requirement for Agent Skills on Claude follows from this: test each Skill across the models that the organization uses, among Haiku, Sonnet, and Opus.